`src/oauth.ts` in the Linear × Claude Managed Agents quickstart (anthropics/claude-quickstarts) builds the OAuth redirect URI from `BASE_URL`:

```
${BASE_URL}/oauth/callback
```

It sends that URI on both the authorize redirect and the token exchange. Linear rejects the exchange unless the URI matches the callback URL registered on the OAuth app character for character. As a result, a new ngrok URL means updating both `.env` and the Linear app.